While tidying an old settings file, a platform administrator named Gwen finds an allow rule left by a predecessor. A note beside it says it lets Claude draft reports about problems so that developers can look them over and send them. Nobody on the team has seen such a draft lately.

The rule names `SendFeedback`, a former built-in tool of Claude Code. It previously drafted feedback reports for you to review and send, and it was removed on December 7, 2026. Permission rules, subagent tool lists and hook matchers refer to tools by their exact names, so Gwen's entry now points at a removed tool. She can delete it from `permissions.allow`, and she should not plan new workflows around Claude drafting feedback reports with `SendFeedback`.